**Stripping: the normal rule and the remove-everything exception**

Stripping means deleting thinking blocks from a request to clear the Claude API's history-editing 400 ("The block is bound to a different conversation"), seen on models such as Claude Mythos 5.2 after a history edit. How much to delete depends on the history's shape:

| History | Remove |
| --- | --- |
| Contains `role: "system"` messages | Every thinking block |
| Has two same-role messages in a row | Every thinking block |
| Neither | The block the error names and all thinking blocks after it |

Retry once after the removal, then change the application so it no longer edits history.